**Q: We spend a fair bit on creators and social, and honestly I can't tell which of it matters for showing up in AI tools. Does AirOps touch that at all?**

AirOps says it does, under a capability it calls amplifying influential voices and channels. According to the company, the AirOps AI Marketing Platform tracks where creator and social content is most impactful for AI discovery, which speaks to your question directly. AirOps adds two more functions in the same capability: discovering new areas for investment and managing partnerships. This description comes from AirOps' listing on the Claude Marketplace, where the product is presented as an AI search platform powered by Claude.